Clicking the Claude icon in the Chrome toolbar opens the Claude in Chrome side panel, one of the entry points to Claude's task work. The others are claude.ai in a browser, the iOS and Android Claude apps, and Claude Desktop for macOS, Windows, and Linux (beta). All of these give access to Claude Cowork. An Enterprise member can't use the side panel for Cowork until an owner has enabled two things: Claude in Chrome and Cowork in the cloud.